**Dots or hyphens in a model alias: does it matter? Some of our laptops run older Claude Desktop builds.**

It matters on those older builds. Before Claude Desktop 4.16336.0, sessions in Claude Desktop on third-party (3P) treat an ID with a dotted version, such as `acme-claude-sonnet-4.6`, as Claude Sonnet 4, and they send no effort level (the setting for how much thinking Claude puts into a response). From 4.16336.0 on, sessions treat both `acme-claude-sonnet-4.6` and `acme-claude-sonnet-4-6` as Claude Sonnet 4.6.

Until every device runs Claude Desktop 4.16336.0 or later, write the model version with hyphens, as in `acme-claude-sonnet-4-6`.